**We're about to roll out Claude Desktop with our own inference provider through MDM. Is there a standard list of domains I can hand to the network team?**

No single list fits every deployment, because the hosts that Claude Desktop needs on third-party inference depend on the configuration you built. Generate yours from the app: open the in-app configuration window (**Developer → Configure Third-Party Inference…**, available after enabling Developer Mode), go to the **Egress** section, and export the allowlist. Have the network team open those hosts on the perimeter firewall before the rollout to devices begins. The export can leave some hosts out, so also open the additional hosts required by the features you turn on.